**Q: Can someone paste a working curl for seeing who requested a connector?**

This calls the Claude API's List Connector Request Requesters endpoint:

```bash
curl https://api.anthropic.com/v1/organizations/connector_requests/$DIRECTORY_CONNECTOR_ID/requesters \
    -H 'anthropic-version: 2026-10-21' \
    -H 'anthropic-beta: ce-connectors-2026-09-16' \
    -H "Authorization: Bearer $ANTHROPIC_API_KEY"
```

Set `DIRECTORY_CONNECTOR_ID` to the connector's directory ID, which starts with `mcpd_`. Set `ANTHROPIC_API_KEY` to an Admin API key with the `read:connectors` or `read:org_audit` scope, or to a Compliance Access Key with `read:compliance_org_data`, a scope accepted only while the Compliance API is enabled. Keep the `anthropic-beta` line, because the request returns `404` without it. The Connectors API is in beta and works for Claude Enterprise organizations only, not for Claude Platform (Claude Console) organizations or those with HIPAA readiness enabled.